"What is the weather, and what time is it, in these three cities?" Sofia's travel app gives Claude separate tools for such lookups. None of them depends on another, so she would like them all requested at once, in one turn of the conversation.

Requesting several tools together is called making parallel tool calls, and the Claude Cookbook has a recipe for nudging Claude toward it: "Encouraging parallel tool calls with a batch tool", published in March 2025. It uses a batch tool meta-pattern to encourage Claude to make parallel tool calls in a single turn. The wording matters, since the recipe describes the pattern as encouraging the behavior. Sofia can find it under Tools at platform.claude.com/cookbook and try the batch tool alongside her existing weather and time tools.